Five separate requests are needed to get a complete initiation report, meaning a first-time equity research coverage report, with the user reviewing each batch of outputs before requesting the following step. For Tesla, the sequence begins like this and continues through Task 5:

```
Request 1: "Do Task 1 for Tesla" → Complete → Deliver outputs
Request 2: "Do Task 2 for Tesla" → Complete → Deliver outputs
```

This one-task-per-request pattern is how the initiating-coverage skill operates. Anthropic publishes it in the equity-research plugin of its financial-services repository on GitHub.